The Claude Security plugin in GitHub Actions is the deep-scan layer for pull requests: its job runs a multi-agent scan of the pull request's changes. Use the job only in a repository where you trust everyone who can push. Anyone who adds text or code to a pull request's branch can steer the scan, have it run that code, and make it send model requests on the job's credential. In a public repository, the review, the job summary, or the report artifact can disclose a live vulnerability, so scan in a Claude Code session to keep findings private.